**Q: Our fraud rules only catch schemes we already wrote rules for. What does Anthropic suggest for spotting new ones?**

Anthropic's financial services guide to building autonomous AI agents describes pattern recognition and anomaly detection that extends beyond traditional rule-based systems through what it calls Claude's multi-dimensional analysis capabilities.

The approach has two stages. First, Claude uses Bedrock's batch inference to analyze historical data held in Amazon Simple Storage Service (Amazon S3) and identify emerging fraud patterns. Those insights are then deployed through real-time monitoring agents.

Unstructured data is part of the input too. The guide lists customer communications, social media signals and dark web intelligence, and says that incorporating them creates an adaptive fraud detection network.